While wiring a sports league's fixtures server to Claude Enterprise, a developer sees what looks like an unfilled placeholder in an example file and reaches for `sed` to paste in the real ID.

In the Docker Compose setup for an MCP tunnel, `${TUNNEL_ID}` in the tunnel client config stays exactly as written. The Compose file passes `TUNNEL_ID` to the `tunnel-client` service as an environment variable. Create the file from the deployment directory:

```bash
cat > config/tunnel-client.yaml <<'EOF'
relay:
  tunnel_id: ${TUNNEL_ID}
  token_file: /etc/tunnel-client/connect-token
proxy:
  url: http://mcp-proxy:8080
  allow_non_loopback: true
drain_timeout: 60s
servers:
  - name: fixtures
EOF

chmod 644 config/*.yaml
```

The part to edit is `servers`, which lists the names of the routes defined under `routes` in the proxy config, `config/mcp-proxy.yaml`. Run the `chmod 644` command once both config files exist, since it covers the pair.